The team behind a travel-planning assistant calls Claude from Python through Amazon Bedrock's `bedrock-runtime` endpoint. To try a feature still in beta, one engineer began assembling request JSON by hand, unsure how the client library would pass the opt-in along.

The Anthropic Python SDK handles it. On an `AnthropicBedrock` client, the engineer calls `client.beta.messages.create` and lists the beta's name in `betas`, next to that beta's own parameter. The SDK puts the value in the request body, which is where Bedrock's InvokeModel API reads betas.

```python
from anthropic import AnthropicBedrock

client = AnthropicBedrock(aws_region="us-west-2")

response = client.beta.messages.create(
    model="global.anthropic.claude-opus-4-6-v1",
    max_tokens=16000,
    betas=["compact-2026-09-04"],
    messages=[
        {"role": "user", "content": "Suggest a city for a May trip."},
        {"role": "assistant", "content": "Lisbon."},
        {"role": "user", "content": "Plan day one."},
    ],
    compaction={"type": "summarize"},
)
```

For a different beta, the engineer replaces both the name and the `compaction` parameter. With Claude Opus 4.6, the SDK install is `pip install -U "anthropic[bedrock]<2"`.